A Developer API key is a secret that you create in the Claude Console and include with every request you make to call Claude. It is a good fit in two situations: a tool that requires a key, and a server where no identity provider is available. The Developer API key is distinct from the Admin API key, whose job is managing an organization. A key is also not mandatory for every integration, because Claude Platform offers authentication methods that don't use one.